Every advisor consultation in Claude Managed Agents (beta) gets a thread of its own, which the platform starts and which ends itself when finished. All such threads carry one fixed name, and an enabled advisor reserves it, so a developer who lists an agent under that exact name receives a 400. The advisor here is the model consulted mid-turn by the session's primary thread, and the reserved thread name is `anthropic.advisor`.